Marketing has handed Tomasz a new logo, a sharper one-line pitch, and a moved help-center address for the company's connector, which is already published in the Claude connector directory. He assumes he must write to Anthropic for each change.

He can make all of them himself. In the dashboard at claude.ai/directory/manage, he opens the listing's submission detail page, where published listings are edited. The listing metadata he can change directly consists of the tagline, description, categories, tool and prompt names, documentation and privacy policy links, support contact, and icon. The company details, meaning company name and website, are editable on that page as well.

Tomasz swaps the icon, rewrites the tagline, and updates the documentation link. He saves the edits and submits them for review, and they stay pending until a reviewer approves them. Editing requires the same access as submitting to the directory.